**Q: I opened Anthropic's Enterprise Search plugin from the knowledge-work-plugins repo and keep seeing things like `~~chat` and `~~email`. What do the double tildes mean?**

They mark placeholders. Files in the Enterprise Search plugin, part of the anthropics/knowledge-work-plugins GitHub repository, use the form `~~category` to stand for whatever tool you have connected in that category. `~~chat` refers to your chat tool and `~~email` refers to your email tool, without naming a product. In practice, `~~chat` might mean Slack for one user, Microsoft Teams for another, or any other chat tool that has an MCP server, the kind of connector the plugin uses to reach a tool. The meaning of each placeholder depends on what you connect.